Several translation issues were beyond the AI model that the manga startup Orange had been using, so the outcome of its model evaluation mattered. Orange assessed various AI models together with professional translators. According to Rei Kuroda, Orange's VP of Studio Localization/Head of International Business, the translators were very surprised by one model, which solved every issue the company had, and strongly recommended it for translation. That model was Claude 3 Opus.